Two maintainers in the Model Context Protocol (MCP) project have fallen out over working styles. Nobody has broken the project's behaviour rules, yet reviews have stalled. A teammate, Ana, hopes that a neutral project group can step in and mediate.

The MCP Governance Working Group does not play that role. In v0.1 of its charter, maintainer disputes and interpersonal conflict resolution outside the Code of Conduct are explicitly out of scope. The charter leaves one narrow opening: scoping a possible escalation path is a candidate future deliverable. Claiming the conflict resolution role itself is not a candidate deliverable, so Ana should not expect the group to mediate. She can still tell the group, through `#governance-wg`, that she sees a need for an escalation path. That channel surfaces community concerns to Core Maintainers in an advisory, non-binding capacity.